**How to get self-hosted Claude Managed Agents running**

With self-hosted Claude Managed Agents, you host the Managed Agents service (the API, the agent loop, and the storage for agents, sessions, and session history) as well as the sandboxes where tools run. These steps take you from having no access to a server that your code can call.

1. **Ask for the download.** Access is by request, so contact your Anthropic account team. If you belong to a Claude Console organization that already has access, sign in to the Claude Console and switch to that organization.

2. **Read the license.** The server software comes under the Software License Agreement: Claude Managed Agents Server, which you can read at https://www.anthropic.com/legal/self-hosted-managed-agents-license.

3. **Find the operator guide.** Inside the archive of every release is `operator-guide.md`, written for that version. Have Claude read it. Claude can then help you configure the server, run it, and write code that connects to it. You install each release yourself, and each new archive brings its own guide.

4. **Keep the key that setup creates.** Setup produces the server API key, which authenticates requests to your server. It fills the role that a Claude API key fills with the hosted service.

5. **Give that key to its holders.** Your applications, the `ant` CLI, and the admin CLI `cma-server-admin` hold the server API key. Your server has the same API as the hosted service, so the SDK and the `ant` CLI work with it.

From there you can start the server and run a first session.